"+ Add more" is an option in the Owner setup flow for Claude enterprise search (Team and Enterprise plans) that sets up additional tools the team needs. It offers two routes: "Select another MCP", which opens the Connectors directory, and "+ Add custom connector". After clicking "Next", the Owner reaches the last screen and can edit the project's name. The left panel displays it in the format "Ask [Name field]". The Owner then enters a description and clicks "Finish set up."